Hoping to open a plugin to the sales team, a developer at a furniture maker puts the team's name, `sales`, at the end of the request path and receives `400`. The Plugins API (Claude Enterprise organizations only) accepts two kinds of `{target}` in `/v1/organizations/plugins/{plugin_id}/installation_settings/{target}`, the path for controlling who can use an organization-owned plugin. The literal `organization` addresses the organization-wide setting. A group's `rbac_group_` ID, such as `rbac_group_01F3xQqQzXyWvUtSrQpOnMlK`, addresses that group's setting. Any other value returns `400`.

Look up the ID with `GET /v1/organizations/rbac_groups`, which needs the `read:rbac_groups` scope. A different error appears when the ID names a group your organization cannot see in that listing: the `POST` that sets the value returns `404`.